**Which Darwin tools come with the auxi plugin for Claude? I'd like the exact names.**

Darwin is what the auxi plugin uses when Claude drafts new PowerPoint slides, and ten tools on the plugin's Claude marketplace listing carry the `darwin_` prefix:

- `darwin_add_slides`
- `darwin_fill_slides`
- `darwin_generate_slides`
- `darwin_image_to_slide`
- `darwin_pdf_to_powerpoint`
- `darwin_rebrand`
- `darwin_resize`
- `darwin_sanitise`
- `darwin_summarise`
- `darwin_translate`

Watch the spelling of two of them: `darwin_sanitise` and `darwin_summarise` both end in "-ise". The plugin works through the auxi add-in, so it needs an active auxi license and Microsoft PowerPoint with the add-in installed, running and signed in, with a presentation open.